"Work product" is the name of the Hebbia capability that generates first drafts. Hebbia, a financial services AI platform powered by Claude, can draft five kinds of deliverable this way: pitches, memos, models, reports, and decks. The drafts follow the format that the team uses, and they draw on work the team has done before.